**Worked example: five messages of an async tool call on the Claude Messages API**

A coding agent on `claude-opus-5-6` uses async tools, a feature that lets the application answer a slow custom tool call at once and send the outcome later. It needs no beta header of its own and works on Claude Opus 4.8 and newer models. The agent's `run_tests` tool takes 4 minutes. The third request carries this `messages` array:

```json
[
  { "role": "user", "content": "Run the tests of the api package and tell me what failed." },
  { "role": "assistant", "content": [
    { "type": "tool_use", "id": "toolu_01", "name": "run_tests", "input": { "package": "api" } }
  ] },
  { "role": "user", "content": [
    { "type": "tool_result", "tool_use_id": "toolu_01", "content": "Started job 12. The tests are still running.", "status": "running" }
  ] },
  { "role": "assistant", "content": [
    { "type": "text", "text": "The tests are running." },
    { "type": "tool_use", "id": "toolu_02", "name": "wait", "input": {} }
  ] },
  { "role": "user", "content": [
    { "type": "tool_result", "tool_use_id": "toolu_02", "content": "A result arrived." },
    { "type": "tool_result", "tool_use_id": "toolu_01", "content": "227 passed, 1 failed: test_login" }
  ] }
]
```

In order, the messages are the task, the slow call, the running result (`status: "running"`), Claude's text with a call to the wait tool, and the closing user message. The second request, sent right after the slow call, has the same `tools` and stops after message three.

Message four holds an ordinary `tool_use` block named `wait` with `{}` as input, placed after a short text block.

Message five puts two results in one `user` message: the answer to `wait` comes first, followed by the test outcome. The ids show which is which. The wait call is answered under its own id, `toolu_02`, while the outcome reuses `toolu_01`, so that id appears in two `tool_result` blocks.